# Four Ways to Reach Zoom Audio and Transcripts, Compared

The `zoom-general` skill is the cross-product reference in the partner-built Zoom plugin for Claude, found in Anthropic's knowledge-work-plugins GitHub repository. It lists four approaches to getting recordings, media or transcripts, and each depends on different plugin skills.

| Approach | What it does | Required skills | Optional skills |
|---|---|---|---|
| Recording & Transcription, Recording Download Pipeline | Downloads recordings and gets transcripts, or auto-downloads recordings to your own storage (S3, GCS, etc.) | `zoom-webhooks`, `zoom-rest-api` | None listed |
| Scribe Transcription Pipeline | Transcribes uploaded files or S3 archives with AI Services Scribe | `scribe` | `zoom-rest-api`, `zoom-webhooks` |
| Meeting Bots | Joins meetings for AI, transcription or recording | `meeting-sdk/linux`, `zoom-rest-api` | `zoom-webhooks` |
| Real-Time Media Streams | Accesses live audio, video and transcripts via WebSocket | `zoom-rtms`, `zoom-webhooks` | None listed |

The first difference is the input. The two recording use cases start from Zoom recordings. Scribe starts from files that you upload or from archives kept in S3, and it runs in fast mode or as batch jobs. A meeting bot joins the meeting itself, which is why its first skill is the Linux Meeting SDK one. Real-Time Media Streams works with live media delivered over a WebSocket.

The second difference is the role of `zoom-webhooks`, the skill for event notifications that Zoom sends as HTTP POST requests to your endpoint. It is required for recording downloads and for Real-Time Media Streams, and it is optional for Scribe and for bots. The REST skill varies too: recordings and bots need `zoom-rest-api`, Scribe treats it as an optional addition, and Real-Time Media Streams does not list it.